**Explicit plus automatic caching for agent loops**

The combination of one explicit breakpoint and automatic caching is the robust prompt caching setup for agent loops on the Claude API. The explicit `cache_control` marker goes on the last block of the static system prefix. It gives that expensive shared part a guaranteed read point that survives whatever happens later in `messages`. The top-level `cache_control` field, where automatic caching is available, handles the growing conversation tail.

```json
{
  "cache_control": {"type": "ephemeral"},
  "system": [
    {"type": "text", "text": "<static agent instructions>", "cache_control": {"type": "ephemeral"}}
  ],
  "messages": [{"role": "user", "content": "Start the task."}]
}
```